**Q: `token exchange failed with status 401` on `mcp-publisher login http`. Bad key?**

Not necessarily. The official MCP Registry (in preview) produces that 401 when it cannot use your HTTP verification endpoint, `/.well-known/mcp-registry-auth`, even if every other client receives the file correctly. Read the rest of the login error, because it carries the Registry's own fetch failure. Examples include:

```text
dial tcp <ip>:443: i/o timeout
HTTP 403: failed to fetch key from ...
HTTP 301: failed to fetch key from ...
```

A message like one of these means the Registry did not get your proof record, which is a different problem from a signature mismatch. Check the published record and the endpoint before you change any keys.